Three questions help explain a gap in retrieved Claude Code history. Did the session authenticate with a Claude Console Developer API key? Did it run through Microsoft Foundry, Google Cloud, or Amazon Bedrock? Was it a cloud session or a cloud scheduled task (formerly a routine) outside any project in the new projects experience, where coverage is in beta? A yes to any one of them places the session beyond Compliance API session transcripts.